**Worked example: Claude at both ends of a seller's day**

Anthropic's June 5, 2026 article on Jared Sires, an account executive who became go-to-market product manager, shows how small routines added up to something he compared to an agent.

*The precursor.* One of Sires's first experiments tackled the question of which of 700 accounts deserved outbound attention. He combined Claude with Apps Script, Google's lightweight development platform, to pull product usage data from internal systems. Each morning Claude ranked the accounts by growth rate. "Each day Claude would give me a brief on who I needed to focus on based on how much they were using," he said.

*Morning.* Later he built the daily brief skill. It reads his calendar, runs a web search on whoever he is meeting, and produces talking points before the first call. It reaches Google Calendar and CRM data through MCP servers, which let it pull relevant information about each customer.

*Evening.* A companion, the daily recap skill, runs at the end of the day. It pulls from Google Docs and meeting notes to draft follow-up emails.

*The pair.* The two skills bookend his calendar. "You couple those together and you get Claude managing your daily tasks, which essentially becomes an agent," Sires said.

*Next step.* At the time of the article, Sires was pushing further into agent territory. He was experimenting with the Agent SDK and chaining workflows, an arrangement in which the output of one Claude run feeds the input of the next.